**Typing out function signatures for a Claude Skills API client. Which path arguments exist, and does every version method need a version passed in?**

There are two path parameters: `{id}` identifies the skill, and `{version}` identifies one of that skill's versions.

Not every version method takes `{version}`. Only two operations take both parameters:

```
GET    /v1/skills/{id}/versions/{version}
DELETE /v1/skills/{id}/versions/{version}
```

Those are Get Version and Delete Version. Create Version and List Versions use `/v1/skills/{id}/versions`, so `{id}` is their only path argument. Get Skill and Delete Skill also take `{id}` alone, at `/v1/skills/{id}`. Create Skill and List Skills use `/v1/skills` and take neither parameter.